**Q: If I write an allow rule that matches an action, the Python Agent SDK will always run it with no further approval. Correct?**

Not in every case. An allow rule normally approves a matching tool call, and that call then runs without reaching `can_use_tool`, the callback that replaces the interactive permission prompt. The exception is the group of actions that no permission mode auto-approves. In the Python Agent SDK, an allow rule doesn't pre-approve those actions.

A matching rule is therefore not a guarantee that the call goes straight through. The permission evaluation flow determines which of these actions reach your `can_use_tool` callback and what happens to them in `dontAsk` and `auto` mode.